**HTTP 502 and `injection failed` on an AWS role**

A Claude Tag admin who connected an AWS role through federated agent access may see Claude answer in a thread with `injection failed` and HTTP 502. CloudTrail is the place to look: an entry for the role with an error code shows that STS declined to issue credentials for Claude's identity token, because the role does not correctly trust Anthropic's issuer. If no entry turns up although the reason mentions a refused sign-in, review the configuration for `InvalidIdentityToken` as well as for `AccessDenied`. The CloudTrail event to search for is named `AssumeRoleWithWebIdentity`.